**Detecting a rate limit from the Claude API in Rust**

*How do I tell "rate limited" apart from other failures in the Anthropic Rust SDK? Searching the error string feels fragile.*

Match on types instead. Any failed call in the Anthropic Rust SDK (beta) returns a `CallError`, and the `CallError::Api` variant holds errors sent back by the Claude API. Calling `kind()` on that error yields an `ApiErrorKind`, so a match guard comparing it with `ApiErrorKind::RateLimit` isolates rate limits:

```rust
match client.messages().create(params).await {
    Ok(message) => println!("{}", message.text()),
    Err(CallError::Api(error)) if error.kind() == ApiErrorKind::RateLimit => {
        eprintln!("Rate limited: {error}");
    }
    Err(error) => return Err(error.into()),
}
```

The middle arm logs the rate limit, while the last arm passes every other failure up to the caller, including API errors of a different kind.